**Briefing: where accounts, holdings and alternatives are reported**

*Subject:* the file `skills/pre-meeting/templates/pre-meeting-template.md` in Anthropic's GitHub repository anthropics/claude-for-financial-advisors. The `/pre-meeting` skill fills it in to produce a document headed "[Client Household Name] — [Timeframe] Review Prep". After an Executive Summary and a Data Note come Client Snapshot, Relationship Signals, Since We Last Met and Portfolio Review, then later sections.

*Accounts.* Client Snapshot states total AUM (assets under management) and the number of accounts. Each account is shown by masked number with its registration type, title and opening date. The same table carries household names and ages, the client-since year, the last review date and the risk profile or IPS (investment policy statement) target.

*Holdings and results.* Portfolio Review lists positions by account and sets current allocation against target, with the drift between them. It reports cash and flows, unrealized and realized gains, and top contributors and detractors. Household performance is set against a blended benchmark for QTD, YTD, 1-year, 3-year and since inception, marked net or gross of fees as the platform reports it.

*Alternatives.* The "Alts held away" line covers alternative investments found on an alts platform: the positions, that platform's own total where it gave one, and upcoming capital calls. The line notes that these are not in the AUM or drift above, and it refers the advisor to the `/alts-brief` skill. A failed check produces "not checked — run /alts-brief if the household holds alts".

*Boundary to watch.* The line disappears when no alts platform was read. Addepar is the template's example of a platform whose holdings the document may already read. Such a read is not an alts read, and alternative positions from it stay in Holdings.